A vice president at a private equity firm receives financial summaries on four target companies from four analysts, and each workbook is laid out differently. She wants to open any file and know where the cash flow figures are.

The datapack-builder skill addresses this. It belongs to the Investment Banking plugin in Anthropic's financial-services GitHub repository and builds data packs, which are standardized Excel workbooks for investment committee review. The skill tells Claude to use a standard 8-tab structure unless explicitly instructed otherwise:

1. Executive Summary
2. Historical Financials (Income Statement)
3. Balance Sheet
4. Cash Flow Statement
5. Operating Metrics
6. Property/Segment Performance (if applicable)
7. Market Analysis
8. Investment Highlights

With that order, cash flow sits on the fourth tab in every workbook. A different layout requires an explicit instruction, and the sixth tab appears only where it applies.